A real-estate platform ships a Claude-powered chat box where outside agents type any question about a listing and get a free-form reply. The developer has heard that Anthropic's safeguards program is for internal use and concludes that the company is shut out.

The company can still apply. Having people outside the company use a product built on Claude doesn't prevent an application for Enterprise Frontier Safeguards (EFS, in beta). For EFS, the application covers the company's internal use, and coverage of the product depends on what kind of product it is.

The deciding term is *promptable offering*: a product in which outside people prompt the model and get open-ended responses. The listing chat box matches that definition, so the application doesn't cover it. An externally used product that isn't a promptable offering would be covered.